The investment-proposal skill in Anthropic's anthropics/financial-services repository lists five trigger phrases, the wordings that call it up, in the `description` field of its SKILL.md front matter. The field ends with this sentence:

```
Triggers on "investment proposal", "prospect presentation", "pitch new client", "proposal for [client]", or "new client presentation".
```

In the fourth phrase, `[client]` is a placeholder for the client's name. The skill is part of the meeting-prep-agent plugin and drafts proposals for prospective clients.